**Q: We're about to distribute a Mac desktop app that uses the Zoom Meeting SDK. Does the Zoom plugin for Claude say anything about where signing and tokens should live?**

It gives two pieces of advice, both in the notes of its macOS Meeting SDK environment variables reference in Anthropic's knowledge-work-plugins repository. The first is "Keep signing on backend." This fits with how the reference describes `ZOOM_SDK_SECRET`, which it calls the server-side signing secret.

The second applies to your case directly: "For desktop distribution, keep runtime token handling outside checked-in configs." So signing belongs on your backend, and the handling of tokens at runtime should stay out of the configuration files that you check in.